A planner who mostly serves young families worries that his reviews only look backward at returns, and he wants ideas to raise before clients ask. The `/pre-meeting` skill in Anthropic's Claude for Financial Advisors plugin gives the prep doc a fifth numbered part for this, called Planning Opportunities. It holds proactive items: rebalancing, tax-loss harvesting, Roth conversion, RMD/QCD planning (RMD stands for required minimum distribution), 529 funding, beneficiary review and insurance gaps.

The skill also has Claude check the household's key dates against a set of age milestones, such as turning 50 for catch-up contributions or 65 for Medicare. A household member who is at or approaching a milestone is listed there as an opportunity. Under the plugin's division of work, Claude gathers and presents this information, and the planner makes the recommendation.